**Claude Tag API settings and their claude.ai names**

Each setting in the Claude Tag API (beta, Claude Enterprise only) also appears in claude.ai, where an organization owner can change it at **Organization settings > Claude Tag**. A Slack channel's page there uses these labels:

| API setting | Name in claude.ai |
| --- | --- |
| `enabled` | Enable Claude Tag in this channel |
| `instructions` | Channel instructions |
| `model` | Model |
| `environment_id` | Environment |
| `guest_policy` | How should Claude work in channels with guests |
| `reply_mode` | How Claude participates |